**Q: My read is that Anthropic teamed up with NVIDIA on agent security because agents are getting more access inside companies. Is that the reasoning they gave?**

A: Yes, that is the rationale in Anthropic's September 28, 2026 post about the collaboration. Anthropic says companies are moving from using AI to answer questions to deploying agents that handle complex work across business units, use proprietary data and take actions on behalf of users. As models improve, it says, agents find more uses and get more access. The conclusion in Anthropic's words is: "The more access an agent has, the more its company needs to control and check what it does." Claude Managed Agents and NVIDIA OpenShell are the tools the post presents for that control.